Hana consults for many clients and never remembers what each repository calls its default branch. In one of them, Claude Code's `/security-review` fails because `origin/HEAD`, the local ref it diffs her branch against, is missing. She wants a fix that doesn't require the branch name.

Git can ask the remote which branch is its default:

```text
git fetch origin
git remote set-head origin --auto
```

The second command can fail in two ways. `error: Cannot determine remote HEAD` means the remote advertises no default branch, because it is empty or its HEAD points at a branch nobody pushed. Hana then names the branch explicitly with `git remote set-head origin <default-branch>`. `error: Not a valid ref` means her clone doesn't fetch that branch. She widens the refspec first with `git remote set-branches --add origin <branch>` and `git fetch origin`, then tries again.